Interleaved thinking is supported on seven Fable and Mythos models. The Claude Platform feature lets the model think between tool calls, after a result has come back. On the Fable side, the IDs are `claude-fable-5-2`, `claude-fable-5-1` and `claude-fable-5`. On the Mythos side, they are `claude-mythos-5-2`, `claude-mythos-5-1`, `claude-mythos-5` and `claude-mythos-preview`.